**Q: Can I run Anthropic's computer-use-best-practices demo without letting it touch my desktop?**

Yes. The computer-use-best-practices reference implementation in anthropics/claude-quickstarts has a separate switch for each tool family. `enable_computer_use_tools` provides `computer`, `computer_batch` and `open_application`, which control the screen through pyautogui. `enable_browser_use_tools` provides `browser` and `browser_batch`, which run on headless Playwright. Both default to `true`, and at least one of the two must stay on. For a browser-only run, turn off the desktop family with its environment variable, which disables the `computer` tool entirely:

```bash
CU_ENABLE_COMPUTER_USE_TOOLS=false python -m computer_use "..."
```

The opposite setup uses `CU_ENABLE_BROWSER_USE_TOOLS=false`. The README strongly discourages running the agent outside a virtual machine and recommends a disposable macOS VM.